vendor-ai-review, a skill in the ai-governance-legal plugin of Anthropic's claude-for-legal repository, lays out a sequence for Claude once the team's practice profile is loaded. Claude confirms the document type: an AI addendum, the AI provisions of a main agreement, or terms of service. It then reviews the document term by term. If a DPA (the agreement covering data protection obligations) exists but no AI addendum does, it runs an AI addendum gap check. Finally, it compares the vendor's terms with the team's AI policy for consistency.